The chief executive of a mid-sized logistics company has approved a budget for new AI tools but has never opened one herself. She assumes her technology staff can handle the hands-on part and asks what she should do first.

Epic's SVP of R&D, Seth Hain, answered a similar question at Anthropic's "The Briefing: Enterprise Agents," where Jonathan Dahlberg asked what he would tell enterprise leaders just getting started. His first piece of advice was that leaders need to be spending time in AI themselves. "If they're not, that needs to change right now, and not just at work but also personally," he said. Earlier in the conversation he explained that leaders need familiarity with the tools and a sense of where things are developing, which they can then use to give employees time to explore.